`ANTHROPIC_API_KEY` heads the lookup list used when code passes no Claude API credential to a C# v13 client, a Go v2 client or Java v3's `fromEnv()`, all on API version `2026-10-21`. The first item that is set wins:

1. `ANTHROPIC_API_KEY`
2. `ANTHROPIC_AUTH_TOKEN`
3. `ANTHROPIC_PROFILE`
4. the workload identity federation variables
5. the active profile on disk

With the first two both set, the key is used and one warning is emitted: to stderr in C#, logged in Go, to `System.err` in Java.